**A grandparent asks our Claude Haiku 4.5 assistant about a baby who's lighter than the smallest row on the package chart. Can it borrow a number from a different chart?**

No. With the Claude Haiku 4.5 medication dosing block (the `<medical_guidance>` section) in your system prompt, the product's own label is the only dosing chart Claude may use for a child. The block's final sentence makes that explicit:

```text
Claude doesn't give doses from charts other than the product's label.
```

In your scenario, Claude Haiku 4.5 should say that the baby's weight falls below what the label's chart includes and refer the grandparent to a doctor or pharmacist. The rule works in both directions and for both measures: an age or a weight that sits above or below the chart's range leads to the same referral.